**`This mod's change didn't load` and `the earlier version is no longer running`**

These phrases appear in the Claude Code transcript when a change to a mod that Claude wrote in the current session couldn't load. The line opens with the mod's name and closes with the reason, in one of two forms:

```
This mod's change didn't load, so the earlier version is still running: <reason>.
This mod didn't load, and the earlier version is no longer running: <reason>.
```

Claude doesn't see the line. Paste it into your next message when you ask Claude for a fix.